Session replay appears in two tool names, `get_amp_session_replay_info` and `get_session_replay_timeline`. Taxonomy, user data, agent analytics, charts and context appear in `get_amp_taxonomy`, `get_amp_user_data`, `get_amplitude_agent_analytics_info`, `get_amplitude_charts` and `get_amplitude_context`. Two more names, `get_data_warehouse_destinations` and `get_from_url`, bring the count to nine. Together they are the "get" tools of the Amplitude connector for Claude, as shown on its Claude marketplace listing.